**Q: How often did Sourcegraph's product team get Claude-generated feedback reports, and what went into them?**

The reports were weekly. Anthropic's case study says that Sourcegraph, a code intelligence company, incorporated Claude into a workflow for weekly community feedback reports, in which Claude processed data from various sources to generate comprehensive reports for the product team. It was one of two key workflows that the study lists for Sourcegraph's use of Claude for Work, the other being a competitor sentiment dashboard. Both served the purpose of synthesizing and analyzing the vast amounts of community feedback that Sourcegraph collects.